Three numbers govern plugin uploads in Claude for Government: 10 MB, 15 MB and 50 MB. The 50 MB figure caps the uncompressed content of a plugin package, and placing the package in a marketplace archive does not change it. The 15 MB figure is the maximum size of a marketplace archive, the file type that bundles several plugins. The 10 MB figure is the ceiling for an uploaded skill or a single plugin package.